**I'm new to administering Claude Code. How do I write the list of approved places that plugins can come from?**

Use the managed setting `strictKnownMarketplaces`. A marketplace is a catalog of plugins, and this allowlist holds one source object per approved location:

```json
{
  "strictKnownMarketplaces": [
    { "source": "github", "repo": "your-org/approved-plugins" },
    { "source": "git", "url": "https://gitlab.example.com/tools/plugins.git" },
    { "source": "url", "url": "https://plugins.example.com/marketplace.json" },
    { "source": "file", "path": "/opt/marketplace/marketplace.json" },
    { "source": "directory", "path": "/opt/marketplace/plugins" }
  ]
}
```

The `github` and `git` types also accept optional `ref` and `path` fields. Paths for `file` and `directory` need to be absolute. Most entries are compared exactly. The exceptions are `hostPattern` and `pathPattern` entries, which match as regular expressions, and `github` owner wildcards, which match by owner.